**Which repo config files does Claude Tag actually pick up? Do hooks fire?**

After Claude Tag finishes cloning a repository that an admin granted to the Slack channel, these load into the session:

- `CLAUDE.md`
- `.claude/CLAUDE.md`
- `.claude/rules/*.md`
- the skills in `.claude/skills/`

Hooks are the exception. Any hooks defined in the repository's `.claude/settings.json` don't run in a Claude Tag session, even though the file is checked in alongside the rest of your Claude Code configuration. If your workflow counts on a hook firing, don't expect that behavior when the task comes from tagging `@Claude` in Slack. Nothing in the list loads before the clone completes, because the session starts in a sandbox with no repository.